Repository grants in Claude Tag (Claude working in Slack, on Team and Enterprise plans) act as a floor when they are made for all of Slack or for a workspace. An access bundle, a named set of connections, repository grants, domains, plugins, and instructions, adds repositories on top when it is bound to a workspace or channel, and narrower scopes only ever add. The real ceiling sits upstream of any bundle, in the repository selection of the Claude GitHub App installation on github.com.